**Q: There's an old note on an open deal saying "customer is lost." Notes hygiene means `crm-autopilot` deletes junk like that, doesn't it?**

No. The notes-hygiene check in `crm-autopilot`, a skill in Anthropic's small-business plugin, never removes or alters an old note. It flags notes or activities older than 90 days that explicitly contradict the current deal state. A "customer is lost" note on a deal still in an open stage is one example, and a note with an outdated contract amount is another. The skill tells Claude to add a new note clarifying the current state and to "never edit or delete" the old one. Its wording is "Append, don't rewrite history."